A colleague told Yuki that the company's newly connected document server comes with a helper for PDFs, but nobody remembered its name. Yuki works in VS Code and doesn't want to guess commands.

That helper is an MCP skill, a skill that an MCP server provides to Claude Code alongside its tools. To find it, Yuki types `/` at the prompt. That works in the terminal, in VS Code, and in the Desktop app's Code tab. In the terminal or VS Code, this command is also available:

```text
/skills
```

There are two ways to use the skill: ask Claude, or type the skill's name, which has the form `<server>:<skill>`, as a command. MCP skills require Claude Code v2.1.331 or later, and skills from claude.ai connectors require v2.1.347 or later.